A freelance copywriter named Gareth already pays for Claude Pro through the website. His sister, not knowing this, bought him the very same plan as a present. He is thinking of setting up a second account just so the present isn't wasted on something he already has.

A second account isn't needed. When a Pro subscriber on the web redeems a Claude gift subscription for Pro, the existing Pro subscription is extended by the gift duration. Gareth signs in to his usual account on the web, clicks "Redeem your gift" in the email or enters the code at claude.ai/gift/redeem, and confirms. This outcome applies to web subscribers. Someone with an active subscription through the iOS App Store or Google Play Store must wait for it to end before redeeming.